**To save time in my Electron app, I figured I could hand the Zoom Meeting SDK its token and kick off the meeting join immediately. That's fine, isn't it?**

No, that skips a step in the recommended order. The authentication pattern for the Meeting SDK on Electron, in the partner-built Zoom plugin of Anthropic's knowledge-work-plugins repository, has the app do four things in sequence:

1. Initialize the SDK.
2. Send the SDK JWT (the JSON Web Token generated by your backend) to the auth module.
3. Wait for the auth callback to report success.
4. Continue to joining or starting the meeting.

Your plan jumps from step 2 to step 4. Hold the join or start until the auth callback has come back successful.